Claude's connector authorization request lasts 30 minutes, counted from when your authorization server saved it. If more time than that has passed before the final redirect, Claude refuses the redirect. In sign-up from a connector with Claude, a Claude Platform beta, your server therefore sends no redirect at all for such a request and asks the person to connect again from Claude. Save the current time alongside the request so that you can check its age.